**CLAUDE.md in anthropics/riv2025-long-horizon-coding-agent-demo**

The CLAUDE.md file in Anthropic's GitHub repository anthropics/riv2025-long-horizon-coding-agent-demo provides context for Claude Code sessions working on that repository. The repository was built for the AWS re:Invent 2025 demo and is now archived and unmaintained. One part of the file defines an onboarding flow. Claude Code is told to run it when the user's first message is a greeting such as "hi" or "hello", or says "help", "get started", "setup" or "how do I use this", or otherwise gives no concrete task. A user who brings a specific task gets no onboarding: the flow is skipped entirely.